Fatima manages a regional coffee chain's account at an agency. Her client keeps asking how the chain stacks up online against two rivals, and assembling the side-by-side report by hand takes her most of an afternoon.

One of the example requests for the Brand24 app in Claude is "Compare my brand with competitors." According to the Brand24 listing in the Claude marketplace, this request analyzes four measures across multiple brands: share of voice, sentiment, reach and discussion volume. The listing adds that the analysis happens without building reports manually, which is the step that costs Fatima her afternoon. She adds the Brand24 app to Claude and types the request into a conversation. The comparison she gets back is based on her Brand24 data, as are the app's other answers about brands, competitors and campaigns.